A newly hired head of business development at an education technology startup has spent weeks reading about AI tools and has not yet tried anything with her reps. She wants the single most useful tip from someone who does this work daily. John Albert, a business development rep at Anthropic, closes his August 7, 2026 article on how his team uses Claude with what he calls his best advice: "Just start experimenting." His reasoning is that the more context and tools a team gives Claude, the more the team can get done. In his own setup, context includes a sales knowledge base, outbound guidance and ideal customer profile criteria. The tools Claude connects to include Salesforce, Apollo, Common Room, Gong and the company's data warehouse.